`${VAR}` and `${VAR:-default}` are the two forms of environment variable reference that Claude Code accepts in `.mcp.json`, its project file for MCP (Model Context Protocol) servers. The plain form, `${VAR}`, is replaced by the value of the environment variable `VAR`. The second form gives the value of `VAR` when that variable is set and the text `default` when it is unset. An empty string counts as set, so it does not trigger the default. Certain credential names, such as `ANTHROPIC_AUTH_TOKEN`, read as empty in a remote server's `url` and `headers` under either form.